`error.details.error_code` is the field that holds the specific error code in a failed response from the Claude Enterprise Admin API's beta sign-out endpoint, `POST /v1/organizations/users/{user_id}/sign_out`. The body around it follows the standard Claude API error shape. An attempt to sign out the organization's primary owner, for example, returns this:

```json
{
  "type": "error",
  "error": {
    "type": "invalid_request_error",
    "message": "...",
    "details": {
      "error_code": "cannot_sign_out_primary_owner"
    }
  },
  "request_id": "req_018EeWyXxfu5pfWkrYcMdjWG"
}
```